Marta sells handmade leather bags and has four photos of her best seller. She wants an ad image and a short clip that show the real bag, and she wonders whether a generation tool can take more than one picture at once.

QuickDesign's command-line tool can. The QuickDesign skill, published in the anthropics/claude-plugins-community repository, says two commands accept several reference images: `quickdesign image generate --model nano-banana-2` for image edits, and `quickdesign video generate --provider seedance` for Seedance 2.0 R2V (reference-to-video). A reference image is a photo the model works from instead of a written description. The `--reference-image` flag is repeatable, so Marta adds it once per file:

```bash
quickdesign image generate \
  --model nano-banana-2 \
  --reference-image /path/to/avatar.jpg \
  --reference-image /path/to/product-side.jpg \
  --reference-image /path/to/product-top.jpg \
  --prompt "@Image1 holds @Image2 / @Image3 in her right hand." \
  -o ./edit.png --wait
```

The prompt points at each photo by its label, `@Image1`, `@Image2` or `@Image3`, numbered in the order the files were passed.